**Storage window: chats and tasks (Claude Desktop on 3P)**

The **Storage** window in Claude Desktop on third-party (3P) deletes a user's inactive chats and tasks, except pinned ones. That includes runs of scheduled tasks and the inactive chats and tasks of a project that is in use. With them go the files, live artifacts, designs, and slide decks that automatic deletion of idle sessions deletes with a chat or task. Other files stay, such as a task's live artifacts, designs, and slide decks, the rest of `~/Claude/`, and files in folders that the user connected. The deletions can't be undone.